**Q: Before I bring this to my team, can you walk me through what happens from start to finish when the finance plugin's journal-entry skill runs?**

Anthropic's finance plugin, in the anthropics/knowledge-work-plugins repository, lays out a five-step workflow for its journal-entry skill:

1. Gather source data, such as the trial balance and subledger detail.
2. Calculate the entry according to its type.
3. Generate the journal entry in a standard format.
4. Run a review checklist before finalizing.
5. Provide the output, including the formatted entry and supporting calculations.

Calculation comes after the data is collected, and the checklist sits between drafting the entry and delivering it. The skill also says qualified financial professionals should review all entries before posting.